To caution readers about one variant in a hillclimb eval report while keeping its results visible, an adapter can attach a note to that variant. Readers see a WARNING badge and get the note's text on hover. Tables and charts go on including the flagged variant, so the note cannot be used to remove it from a comparison. The state field that carries this text is the variant's `suspicious.note`.